# Runbook: A Batch That Checks Documents Against the Web with Claude

A team verifies several thousand product guides against current sources, using Claude's web search tool in batch requests. Checking large document sets is a common batch workload for server tools (tools the Claude API executes itself), and every server tool supports batch processing.

**Before submitting**

- If each request sets `allowed_domains`, confirm the list is a subset of any allowed list your organization configured in the Claude Console. Entries beyond it trigger a validation error, and including a domain the organization blocks brings a `400` error naming the conflicts.
- With a `_20260209` or later web search or web fetch version, leave code execution out unless you want it for other work. These versions apply dynamic filters to results through code execution, which the API provisions on its own, with one container shared by both tools. A `code_execution` tool you add yourself must be `code_execution_20260120` or later, or the API rejects it.

**While it runs**

The API executes tool calls in a server-side agentic loop. That loop behaves in a batch as it does in a synchronous request, except that each turn is allowed more iterations.

**When results arrive**

Sort them by `stop_reason`. A value of `"pause_turn"` on a result that hit the iteration limit means the turn is unfinished.

- Without Resumable Messages, submit a follow-up request that carries the returned content.
- If the request enabled Resumable Messages, a beta feature, continue in a later batch and send the result's resumption token together with the paused content.